**`--show-prompt` in the Agent SDK workshop**

The `--show-prompt` flag of `./workshop demo` dumps the full assembled system context of the guided demo's agent, which is built with the Claude Agent SDK for Python. The output covers everything the SDK built from the config: the prompt, the allowed tools, the sub-agent definitions and the hooks. Running the command at each stage of the demo shows exactly what the model sees and how the context grows as features are enabled.

```bash
./workshop demo --show-prompt
```